Two of Helen's servers are down. Running `claude mcp list`, she sees an error code and an explanation beside the first, but beside the second there is only `✘ Connection error`. She suspects her terminal cut off the rest of the line and widens the window.

No text was lost. Claude Code deliberately appends no failure detail to an MCP (Model Context Protocol) server's `✘ Connection error` status. The exception text it would print there can embed the expanded server URL, and that URL can carry secrets.

Her first server has the other status, `✘ Failed to connect`. For that one Claude Code shows the HTTP status or error code plus any error text the server returned, with credential-like text redacted and the expanded URL left out. Either failure status means Claude Code couldn't connect to that server, not that the list command failed.